Low values trigger red for coverage and liquidity: under 2.5x for Interest Coverage, under 1.0x for Current Ratio and under 0.75x for Quick Ratio. To show green, those metrics must exceed 4.0x, 1.5x and 1.0x in the same order. Anything between the two cutoffs is yellow, meaning 2.5x-4.0x, 1.0x-1.5x and 0.75x-1.0x. The thresholds are set by the formatting reference of the 3-statement-model skill, part of the model-builder plugin in Anthropic's GitHub repository anthropics/financial-services.